**I heard the Zoom Cobrowse SDK lets you supply your own session PINs, and that this is tied to the npm route somehow. True?**

True on both counts, going by the zoom-cobrowse-sdk skill in the partner-built Zoom plugin (anthropics/knowledge-work-plugins). The feature is called BYOP, short for Bring Your Own PIN. For custom PIN codes, the skill points to its BYOP example, `examples/byop-custom-pin.md`, and to `enable_byop` in its JWT authentication guide, `concepts/jwt-authentication.md`. The skill cites that same BYOP example for integrating through npm rather than the CDN, alongside the npm integration part of `concepts/distribution-methods.md`. It describes BYOP mode as "Bring Your Own PIN with npm integration".